The owner of a regional software reseller notices that the last page of a partner contract would send any quarrel to a faraway city. He asks his lawyer what else on that page matters.

For governing law and dispute resolution, the /review-contract skill in Anthropic's legal plugin (knowledge-work-plugins repository) tells Claude to review the choice of law, the dispute mechanism (litigation, arbitration, mediation first), venue and jurisdiction for litigation, and arbitration rules and seat if arbitration applies. Jury waivers, class action waivers and prevailing party attorney's fees are also reviewed. The common issues it lists are an unfavorable jurisdiction such as an unusual or remote venue, mandatory arbitration with rules favorable to the drafter, a jury trial waiver without corresponding protections, and no escalation process before formal dispute resolution. The skill does not provide legal advice, so the lawyer should verify what it finds.